**A Windows error that points to a missing program**

Raúl supports a newsroom's Windows laptops. A developer there can't reach a content server from Claude Desktop. The connection test says "Host key can't be checked", and the error card says that the host needs a different SSH client. Raúl expected a key problem to show up as a key error.

In Claude Desktop SSH remote sessions on Windows, a missing `ssh-keygen.exe` can appear in more than one way. Besides "SSH host key verification failed", it can appear as a card of the "Host needs the OpenSSH client" kind, with "Host key can't be checked" in the connection test.

Raúl therefore looks for the program. If `sshClientPath` is set, he checks beside the program that it names. He also runs this in a new Command Prompt or PowerShell window as the user who runs Claude Desktop:

```text
where.exe ssh-keygen
```